`ant files download` is the CLI command for downloading a file that Claude's code execution tool created in the Files API. Its counterpart in the Python, TypeScript and Ruby SDKs is one method with the same spelling in all three languages.

```text
CLI:                       ant files download
Python, TypeScript, Ruby:  client.files.download()
```

Both correspond to `GET /v1/files/{file_id}/content`. The file they retrieve persists in the Files API until it is deleted.